**Q: Since the model belongs in the URL on Claude Models on Google Cloud (Google managed), I've started deleting `model=` from our Python SDK calls. Am I doing this right?**

Put those arguments back. Dropping `model` is a rule for cURL bodies only. On this offering the endpoint URL names the model, so a hand-written cURL request must omit `model` from its body. The Anthropic SDK hides that difference: you pass `model` the usual way, and the SDK lifts the value out and places it in the URL.

```python
from anthropic import AnthropicVertex

client = AnthropicVertex(project_id="MY_PROJECT_ID", region="global")

message = client.messages.create(
    model="claude-opus-5-6",
    max_tokens=1024,
    messages=[{"role": "user", "content": "Name three prime numbers."}],
)
```

This example calls Claude Opus 5.6, which returns a 403 error unless the project has data sharing turned on or zero data retention approved for that model.